**Stopping a streamed reply early on a Claude message thread**

Suppose a chat user presses a stop button halfway through Claude's streamed reply and then types a new message. On a message thread (beta, Claude Messages API), where the server briefly holds the conversation, the thread has to be free before that next turn goes out. The application has two ways to free it: consume the rest of the stream, or close the stream. This cleanup is one of the jobs that the SDK message thread helper leaves to the developer in each SDK language that ships it.